**Claude Code's ultrareview once told me to run `git fetch --unshallow origin`, and git answered with a fatal error. Did I break my repository?**

That error doesn't indicate damage; it says your clone was already complete. Before v2.1.221, the hint attached to Claude Code's `Could not find merge-base` error suggested `git fetch --unshallow origin` for every base branch it had fetched from origin. On a complete clone, that command fails:

```text
fatal: --unshallow on a complete repository does not make sense
```

From v2.1.221, the hint for a fetched base branch suggests the unshallow command when Claude Code can't tell whether the clone is shallow. Otherwise it reports that the branch shares no history with HEAD and suggests passing your real base with `/code-review ultra <branch>`.